`updated_at` (C# and Go `UpdatedAt`, Java `updatedAt()`, PHP `updatedAt`) drives incremental reads of Claude Academy enrollments, members' course records in the Admin API for Claude Enterprise organizations. Filter by the largest value read so far, as in this Python SDK call. The filter can also return unchanged enrollments. It doesn't report ones that leave the list, such as when a member leaves the organization or deletes their Claude Academy data. It might miss an enrollment when its member rejoins or when an email address or course title changes.

```python
client = anthropic.Anthropic()

enrollments = client.organization.academy.enrollments.list(
    updated_at_gte="2026-10-08T18:04:10.250000Z",
    order_by="updated_at",
    order="asc",
    limit=1000,
)
```